**`Elicitation` and `ElicitationResult` on exit 2**

`Elicitation` and `ElicitationResult` are Claude Code hook events that occur inside MCP tool execution, and both can block. Exit code 2 from an `Elicitation` hook declines the request, and no dialog appears. Exit code 2 from an `ElicitationResult` hook blocks the response instead, so the action becomes decline.